**The `validate_token_resource` setting**

`validate_token_resource` is an `AuthSettings` option in the Model Context Protocol (MCP) Python SDK. With it enabled, the SDK refuses a token whose `AccessToken.resource`, the value reported by the server's verifier, isn't the configured `resource_server_url`. It requires SDK version 2.2, and earlier versions ignore it. The setting never inspects the token itself, so the verifier must still pass `audience` to PyJWT's `jwt.decode`.

```python
AuthSettings.model_validate(
    {
        "issuer_url": "https://auth.example.com",
        "resource_server_url": "http://localhost:3000/mcp",
        "required_scopes": ["mcp:tools"],
        "validate_token_resource": True,
    }
)
```